**Q: MCP architecture: which part is the client, and which part talks to Claude?**

In the basic Model Context Protocol (MCP) architecture, the MCP Client is your server. The naming can be confusing, because your server plays the client role here, while the term "MCP Server" refers to the separate components that it connects to. One client can connect to more than one MCP Server, and each of those calls an outside service such as GitHub. Your server is also the part that exchanges messages with Claude. It therefore has two-way communication in two directions: with Claude on one side and with the MCP Servers on the other.